**I wrapped `ant apply` in a cron script. The log shows a plan, then "cannot ask for confirmation without a terminal", and my Claude agents are unchanged. Is my install broken?**

The install is fine. `ant apply` normally shows its plan and waits for you to approve it, but a run with no terminal has nobody to ask, so it prints the plan and stops with this message:

```text
cannot ask for confirmation without a terminal; re-run with --yes to apply, or --dry-run to see the plan only
```

Pick the flag that matches what the script is for:

```bash
ant apply --yes .      # apply without a confirmation prompt
ant apply --dry-run .  # print the plan, change nothing
```

`--yes` is required for applying whenever there is no terminal. The `.` names the project directory, so newly added resource files are included too.